A small property management company runs its MCP tunnel stack for Claude Enterprise with Docker Compose on a single host. The same machine runs other applications, several of which have a folder called `data`. The tunnel was compromised and stopped, and the engineer needs to erase its keys without harming the other applications.

On Docker Compose, the credentials are removed by deleting the install's `data/` directory, which can hold the private key of the certificate authority (CA) or server certificate. Give the full path, which protects other directories that share the name:

```bash
sudo rm -r /path/to/mcp-tunnel/data
```

Replace the placeholder with the compromised install's own directory. If the security team needs evidence, put one copy in encrypted offline storage before running the command. Deleting the directory keeps a new install from using the old CA again.